**The compiler rejects an event handler**

Mei is new to the TypeScript Agent SDK. She wrote a plain synchronous function to react to agent events, and TypeScript refuses to accept it. A function used as a hook must match the `HookCallback` type:

```typescript
type HookCallback = (
  input: HookInput,
  toolUseID: string | undefined,
  options: { signal: AbortSignal }
) => Promise<HookJSONOutput>;
```

The return type explains her error. A `HookCallback` returns a `Promise<HookJSONOutput>`, so she declares the function `async` and has it resolve to a `HookJSONOutput` value.

The callback receives three arguments. The first, `input`, is a `HookInput`, the union of all hook input types. The second, `toolUseID`, is a string or `undefined`, so her code must handle the case where no ID is passed. The third is an `options` object whose `signal` property is an `AbortSignal`.